Is a user's voice used to train Anthropic's models?

No. A person on a consumer product such as Claude Free, Pro or Max who speaks a prompt does not have their voice used for model training. That exclusion covers the voice only. Where the person has permitted Anthropic to use chats or coding sessions to improve Claude, the written transcript of what they said may be used. These rules govern dictation, the speech-to-text prompt feature of the Claude mobile apps.